**Worked example: rotating a collector credential on an Anthropic telemetry destination**

An organization exports spans to its OpenTelemetry collector through the `anthropic_beta_telemetry_destination` resource of the Anthropic Terraform provider (public beta). The collector checks an `authorization` header, so the configuration sets it in `headers_wo`, the sensitive map of request headers that the API sends with every delivery:

```terraform
resource "anthropic_beta_telemetry_destination" "example_beta_telemetry_destination" {
  endpoint_url       = "https://gateway.example.com"
  workspaces         = { all = {} }
  headers_wo         = { authorization = "..." }
  headers_wo_version = 1
}
```

Because `headers_wo` is a write-only argument, setting it needs Terraform 1.11 or later. Its value is never stored in Terraform state or shown in plan output. The API never returns it either, and reads list only the names in `header_names`.

When the credential changes, the new value has to fit the header limits. A value is printable ASCII of at most 4,096 characters and can't begin or end with a space. The map holds at most 20 headers, each name is at most 128 characters, no two names may differ only in case, and names and values together come to at most 16,384 bytes.

Editing the value alone sends nothing new, since Terraform cannot see when a write-only value changes. The operator also changes the `_wo_version` companion:

```terraform
  headers_wo         = { authorization = "..." }
  headers_wo_version = 2
```

Any number works, and the number itself is not sent to the API. On apply, the provider sends every configured header in place and removes the others. Adding or removing a header takes the same pair of edits.